**Q: I'm writing my first Claude Code slash command. I assume it won't work unless I add that block between the dashed lines at the top. Correct?**

No, the block is optional. It is called YAML frontmatter, and it holds metadata between two `---` lines at the start of the Markdown command file, ahead of the command prompt. The frontmatter reference in Anthropic's plugin-dev plugin states: "All fields are optional. Commands work without any frontmatter." A file that contains only the prompt is a working command.

When you do want frontmatter, it looks like this:

```markdown
---
description: Brief description
allowed-tools: Read, Write
model: sonnet
argument-hint: [arg1] [arg2]
---

Command prompt content here...
```

Because every field is optional, you can include only the ones you need from `description`, `allowed-tools`, `model` and `argument-hint`.